**Enterprise Admin Console sign-in and Claude Desktop bootstrap servers**

The Enterprise Admin Console can displace a bootstrap server, the self-hosted endpoint that supplies per-user Claude Desktop configuration. On a device whose MDM profile carries the bootstrap keys, a user who signs in to any organization that uses the Enterprise Admin Console can move the device to that organization's configuration. The app then stops contacting the bootstrap server. To prevent the move, restrict the device to Claude Desktop on 3P in the MDM profile itself.